**Am I right that Claude's WeTransfer plugin can email the files to people, so I don't have to paste a link myself? And whose name is on that email?**

That's correct. With the WeTransfer plugin from the Claude marketplace, you can add one or more recipients, and WeTransfer emails the transfer to them for you. It is sent from your own WeTransfer account, the one you connected to the plugin. You can also include a title and a message with the transfer, though both are optional. Emailing is the alternative to the plugin's other delivery method, which returns a shareable download link for you to distribute.